Claude Cowork has a set of enterprise features for organization-wide deployment, which Anthropic presented as new in its webinar with PayPal. Role-based access controls scope who gets what by group. Group-level spend caps make costs predictable. Usage analytics and OpenTelemetry support provide monitoring. Granular admin controls govern connectors and tools.